When a self-hosted Claude Managed Agents server finds the same setting in both its YAML settings file and its environment, it uses the value from the environment variable. With no variable set, the file's value applies, and the default is used only when neither supplies one. The variable level exists for most settings but not for all of them. Every setting, however, is identified by a key.